**For batch moderation with Claude, each comment becomes its own item in the `messages` list, correct?**

No. In Anthropic's Python example for batch content moderation, the grouping takes place in the prompt text. The function `batch_moderate_messages` writes all the comments and the unsafe categories into one string, `assessment_prompt`, and sends that string as a single user turn. The `messages` parameter therefore has exactly one element, however many comments the batch contains:

```python
response = client.messages.create(
    model="claude-haiku-4-5-20251001",
    max_tokens=2048,
    messages=[{"role": "user", "content": assessment_prompt}],
)
```

Here `client` is the Claude API's Python SDK client. That one `client.messages.create` call moderates the entire batch, an approach intended to cut costs when real-time moderation isn't required.